Ravi shares a task board, built as a Claude artifact that reads from one of his connected apps, with his colleague Ana. She expects his connection to carry over, and it doesn't. With Enable artifact connectors on in a Claude Team or Enterprise organization, each user connects their own apps, even when the artifact is shared. Ana needs to connect the app herself.

Dashboards have one exception. A dashboard shared with live sharing, a Claude Data beta feature, shows results from the connection of the editor who shared it. If Ravi shared a dashboard that way, Ana would see results from his connection. Live sharing has its own setting under Data in Templates, on by default on Team plans and off by default on Enterprise plans.